Reusing a schema that is already defined as a Ruby class takes a conversion step before it goes into a Claude API Message Batch. The Ruby SDK doesn't take a `BaseModel` class or a `BaseTool` class in a batch request's `params`, so the request must be written with hashes. The schema doesn't have to be retyped by hand, because the class provides it through `.to_json_schema`.

```ruby
forecast_schema = Forecast.to_json_schema # goes into a hash; the class itself does not
```